**Create Bundle and repeated requests**

Create Bundle, `POST /v1/organizations/claude_tag/bundles` in Anthropic's beta API for Claude Tag, creates a second Bundle when the same request is sent again, because two Bundles can have the same `display_name`. After a timeout or a 5xx error, the caller should wait briefly and then list the Bundles before resending. The listing comes from List Bundles:

```
GET /v1/organizations/claude_tag/bundles
```